Leaving `instructions` unset on the `compact_20260112` edit selects a built-in summarization prompt that differs from model to model. The edit enables threshold compaction, a beta feature of the Claude Messages API (header `compact-2026-01-12`). Every built-in prompt requests a summary inside `<summary></summary>` tags containing what is needed to continue the task in a future context window. One of them warns that the raw history may not be accessible and will be replaced with the summary, then says:

```text
Write down anything that would be helpful, including the state, next steps, learnings etc. You must wrap your summary in a <summary></summary> block.
```